# Reporting a Claude Code problem and knowing where the report goes

Marisol, a data engineer, hits a repeatable glitch in Claude Code and has been pasting terminal output into a text file to describe it.

The `/bug [report]` command, also available as `/share`, reports a bug or shares the conversation for her:

```
/bug the prompt freezes after I resize the terminal
```

She chooses how much session history to include, then confirms on a consent screen before anything is sent.

The destination depends on her connection. Signed in to Anthropic on a first-party connection, the report goes to Anthropic. On a third-party provider, or without Anthropic credentials, Claude Code writes it to a local archive under `~/.claude/feedback-bundles/`. Marisol's team uses a third-party provider, so she has to forward that archive herself.

In the VS Code extension, on Claude Code v2.1.229 or later, `/bug` opens the extension's own feedback dialog instead.